**Q: I'm fairly new to Anthropic's beta Compliance API. I already have the ID of one review notice. I assume I can fetch just that one instead of listing everything again. Is that right?**

Yes. The beta Compliance API has an endpoint called Get Review Notice, which reads one review notice. It is a GET request with the notice's identifier in the path:

```
GET /v1/compliance/review/notices/{notice_id}
```

Replace `{notice_id}` with the ID of the notice you want. The path extends the one used by List Review Notices, `GET /v1/compliance/review/notices`, which lists Anthropic's notices to the organizations that the API key can reach. When you already know which notice you need, Get Review Notice is the call that reads that single notice.